**Q: I've shipped plenty of C++ but I'm new to Zoom's Video SDK for Windows. There's recording, transcription, screen sharing and more. Is there a common shape to all these features?**

There is, according to the `video-sdk/windows` skill in the Zoom plugin (anthropics/knowledge-work-plugins). The skill teaches a universal 3-step architecture pattern, written as Singleton → Delegate → Subscribe:

1. Get the singleton, the SDK object for the feature.
2. Implement the delegate, which holds your callback methods.
3. Subscribe and use.

The skill states its claim strongly: "Once you learn the 3-step pattern, you can implement ANY feature". The pattern is explained in `concepts/sdk-architecture-pattern.md`, and `concepts/singleton-hierarchy.md` offers a 5-level navigation map of the SDK for the first step.